Resending an identical request isn't the recommended repair for a truncated, crowded-out or tool-diverted summary in Claude's on-demand compaction (beta header `compact-2026-09-04`); something must change first. A truncated summary needs a higher `max_tokens` limit and is flagged by `stop_reason` `"max_tokens"`. A summarization prompt that couldn't fit needs fewer messages or briefer `instructions`, and it appears as `"model_context_window_exceeded"`. A model that invoked a tool where summary text was expected needs `instructions` forbidding tool calls, and that outcome is labeled `"tool_use"`.